**Worked example: shutting down a compromised Helm MCP tunnel in Claude Enterprise**

An engineer runs a tunnel stack installed with Helm under the name `mcp-tunnel`, with its settings in `values.yaml`, which is what the response commands assume. The `mcp-tunnel` Secret could have been exposed. While an Owner goes to archive the tunnel, the engineer captures current and previous container logs, allowing no more than 1 minute:

```bash
for p in false true; do
  (umask 077; kubectl logs -n mcp-tunnel -l app.kubernetes.io/instance=mcp-tunnel --previous=$p \
    --all-containers --prefix --timestamps --tail=-1 --ignore-errors --request-timeout=20s >> ~/tunnel-logs.txt)
done
```

The file can hold sensitive data and belongs on a safe system, but copying it must not hold up the shutdown.

The engineer waits for the Owner to report that the tunnel is archived, then immediately runs the stop commands, which cut open calls:

```bash
kubectl delete deployment,replicaset -n mcp-tunnel -l app.kubernetes.io/instance=mcp-tunnel --cascade=orphan
kubectl delete pod -n mcp-tunnel --grace-period=1 \
  -l app.kubernetes.io/instance=mcp-tunnel,app.kubernetes.io/component=gateway
helm uninstall mcp-tunnel -n mcp-tunnel
kubectl -n mcp-tunnel get pods
```

The final command still shows a gateway pod, so the engineer repeats the whole set. Two kinds of pod would have been acceptable: `mcp-tunnel-setup` pods from a failed setup Job, until the stored credentials are deleted, and, with Argo CD only, finished pods of the `mcp-tunnel-cert-renew` CronJob.

Had the install been managed by Argo CD, the engineer would have turned off automated sync beforehand. Both Argo CD and `kubectl apply` installs drop the `helm uninstall` line. With the stack down, the engineer copies the log file if that has not happened yet.